**`claude plugin validate` in claude-for-legal**

`claude plugin validate` performs the marketplace and per-plugin schema validation that the `claude-for-legal` CLAUDE.md labels the "source of truth". The repository follows the conventions that `anthropics/claude-plugins-official` enforces in CI, and contributors are asked to run the equivalent checks locally before opening a PR. The command runs on the marketplace manifest, on each directory that contains `.claude-plugin/plugin.json`, and on the vendor plugin:

```bash
claude plugin validate .claude-plugin/marketplace.json
for d in */; do [ -f "$d/.claude-plugin/plugin.json" ] && claude plugin validate "$d"; done
claude plugin validate external_plugins/cocounsel-legal
```